Allis Yao, co-founder of the Claude-powered code review platform cubic, said in Anthropic's case study on the company that "Code review became the biggest bottleneck for engineering teams." In Yao's account, the question used to be how quickly a feature could be written. With autogenerated code, she said, the focus shifts to quality: "ensuring the architecture is sound, the code is bug-free, and it actually does what you intended."